**Who turns on HIPAA readiness when the agreement is negotiated?**

Anthropic does. The Claude Console's self-serve HIPAA setup for the Claude API uses Anthropic's standard Business Associate Agreement (BAA), so an organization that needs custom or negotiated BAA terms takes a different route. After the organization gets in touch, Anthropic executes the agreement and then enables HIPAA readiness on its behalf. The contact point for this is the Anthropic sales team. One exception blocks both routes: a record, held by Anthropic, that the organization doesn't process protected health information.